Four ways a Claude Enterprise MCP tunnel's connection check can fail lead to four different follow-ups (on a research preview tunnel, from release 3.0.0):

* One of your route names is absent from the client's log lines: add the route.
* The log says `at capacity`: follow "The tunnel is at capacity", except for an older line from a Helm pod showing `2/2`.
* A pod never reaches `2/2`: follow "A rollout doesn't finish".
* A second search still yields no `relay authenticated` line: follow "The tunnel client never connects".